**Q: Code review question. A colleague "fixed" our computer use 400 by adding the beta header that matches the tool version we send. Should I approve it?**

No. A Claude model that doesn't accept a computer use tool version returns a 400 error even when the request carries that version's beta header. With Claude Opus 5.5 on the Claude API, for instance, `computer_20251124` is rejected whether or not its header is present. The version itself has to change, and there are two routes:

- On a model that supports the computer use toolset, move to `computer_toolset_20260801` and make the other migration changes that go with it.
- Otherwise, use the earlier tool version listed for your model and platform, if there is one.

An earlier version isn't guaranteed to exist for every model and platform pairing, so check before relying on it.